**Stating slide count, page count or contents in ordinary words**

Length and contents of a generated document can be requested in everyday language when using Anthropic's pre-built Agent Skills through the Claude Messages API. A page count fits into "Write a 2-page report on the benefits of renewable energy", a prompt for the Word Skill `docx`. Contents are specified in "Create a quarterly sales tracking spreadsheet with sample data", written for the Excel Skill `xlsx`. A slide count closes "Create a presentation about renewable energy with 5 slides", meant for the PowerPoint Skill `pptx`. In Python, such text goes in the `content` of a `user` message:

```python
messages=[{"role": "user", "content": "Write a 2-page report on the benefits of renewable energy"}]
```